**Q: I assumed a security chief's goal with AI agents is to drive the risk down to nothing. Isn't that Anthropic's view too?**

No. Jason Clinton, Anthropic's Deputy CISO, argues against that goal in "Zero risk isn't the job: a CISO's guide to agentic AI." He writes that a CISO's responsibility in the age of agentic AI "is not to achieve zero risk." The job, in his words, is "to make agentic risk legible and bounded." Once risk is in that state, security leaders can deliberately accept what they are able to manage. The result he wants is that the business moves on the security team's terms instead of moving around the team.